**Incident walkthrough: a staging trust domain gets two different 401s**

*Background.* A team's production pods already called the Claude API through Workload Identity Federation, which exchanges a JWT-SVID (a short-lived token holding a SPIFFE ID) from Idira Secure Workload Access (SWA) for an Anthropic access token. The team then created a second SWA trust domain for staging.

*Planning.* Reusing the production federation issuer was ruled out early. Every trust domain has an issuer URL and signing keys of its own, so each one needs its own federation issuer registration.

*First failure.* The staging call returned `401` `authentication_error`. The engineer opened the **Authentication events** tab in the Claude Console, which shows token exchanges and the reason a failed one was refused. The reason was `jwt_kid_not_in_jwks`. The first check for that reason is the URL on the rule's issuer, which must be the SWA issuer URL. Here it was the Kubernetes cluster's. Had the URL been correct, the next subject to examine would have been key rotation and caching.

*Second failure.* After the URL was retyped, the tab reported `jwt_issuer_mismatch`. The engineer read the token's `iss` claim and confirmed that it was the staging trust domain's issuer URL, which is the condition for applying the fix. The registered `issuer_url` differed from `iss` by a trailing slash. Setting `issuer_url` to the exact `iss` value, slash included, resolved it.

*Outcome.* Claude replied, and the tab showed a successful exchange for the staging workload.